**Q: If I give the alts brief a cutoff date, my understanding is that it bounds only the recent activity, while things like commitments and IRR still cover the fund's whole life. Do I have that right?**

Yes. In the `/alts-brief` skill of Anthropic's Claude for Financial Advisors plugin, the read of the alts platform (iCapital, Addepar or CAIS) is time-bounded in parts, with a different window for each:

- Recent activity covers the lookback window and ends at the advisor's cutoff date if one was given.
- Commitment, called-to-date, paid-in, unfunded, each position's cumulative cash flows and the platform's performance metrics are inception-to-date.
- Net asset value (NAV) is the latest the platform reports.

The cutoff date thus marks the end of the activity window, while the cumulative figures run from inception.